A graduate student in urban planning has inherited a bus ridership file from a former lab member. She does not know how it is laid out or whether it is in good condition. Her advisor has also asked, in passing, which routes lost riders last winter.

Those are two different needs, and Claude's Data plugin has a command for each. The `/explore-data` command profiles a dataset's shape and quality, which addresses her uncertainty about the file itself. The `/analyze` command handles ad-hoc data questions, meaning one-off questions like the one from her advisor. She can upload the ridership data as a CSV or Excel file, since the plugin works without a data warehouse connection, then use `/explore-data` to learn about the dataset and `/analyze` for the question about routes.